A user of Claude Desktop's Code tab may see an SSH connection in the environment selector that can't be deleted and that allows no edits except to the user's own **Worktree folder**. Such an entry is a managed connection, set up in advance by an administrator for running Claude Code on a remote machine. It comes from the managed setting `sshConfigs`.